Privacy counsel reviews an AI lead-scoring tool the sales team already runs and finds an older registry row for it whose conditions no longer match how the tool is used. Should she add a fresh row? The use-case-triage skill of the ai-governance-legal plugin, in Anthropic's claude-for-legal repository, says that triaging something already deployed often surfaces exactly this: a superseded entry in the use case registry whose conditions have drifted from current practice. In the skill's view, updating that entry is usually the right follow-up rather than adding a new row. It adds a second instruction for cases where the retroactive classification comes out conditional: those conditions should be confirmed in place now, not assumed.